**The read-then-follow protocol**

Read-then-follow is how an agent uses repository skills in Claude Managed Agents (beta `managed-agents-2026-04-01`). Repository skills are the skills discovered in a mounted GitHub repository's `.claude/skills/` directory, on Anthropic-hosted `anthropic_cloud` environments. When a request matches a skill's description, the agent's model, for example `claude-sonnet-5-5`, opens that skill's `SKILL.md` with the built-in `read` tool. It then follows the instructions in the file, and that includes any scripts or reference files shipped with the skill.